A validation lead at a drug manufacturer hears that an engineer wants to tweak an AI tool used in regulated production work and push the update the same afternoon. She wonders whether small edits can go straight in. Anthropic's Enterprise AI Transformation Guide for Life Sciences points to change control, which it describes as documenting and reviewing modifications before they reach a regulated environment. The order matters: the change is written down and reviewed first, and only then released. The guide lists change control among the things to build for from the start, because software supporting regulated development and manufacturing must meet Good Practice (GxP) expectations and, for electronic records and signatures, 21 CFR Part 11. It places change control alongside validation, audit trails and data integrity, and it warns that retrofitting compliance after deployment is costly and sometimes impossible without rebuilding.